**Q: Can `inference.model_id_prefix` reshape model IDs for Vertex or Foundry on a self-hosted Claude Managed Agents server, like it does on Bedrock?**

No. `inference.model_id_prefix` (`CMA_INFERENCE__MODEL_ID_PREFIX`) works only with the `bedrock` provider, where it puts the same text in front of every model ID.

The setting you want is `inference.model_id_overrides`, which works with `bedrock`, `vertex`, and `foundry` only. It is a map from a model ID to the exact ID that the provider expects, written one model at a time in the YAML settings file. With `foundry`, the value on the right is a deployment name.

```yaml
inference:
  provider: foundry
  model_id_overrides:
    "<model-id>": "<deployment-name>"
```

On `bedrock`, both settings are available: the prefix covers all model IDs, and the overrides name exact IDs for individual models.